Some applications need a long Claude response but have no use for individual stream events. They can still stream, which is advised with a large `max_tokens`, and let the Anthropic SDK read the events and hand back a whole `Message` matching the non-streaming result. In Python, open `client.messages.stream(...)` and call `get_final_message()` on the stream:

```python
client = anthropic.Anthropic()

with client.messages.stream(
    model="claude-sonnet-5",
    max_tokens=128000,
    messages=[{"role": "user", "content": "Draft a long technical report."}],
) as stream:
    message = stream.get_final_message()
```